A travel agency's platform team hands a new credential to the developer of a C# itinerary builder. The note attached says that it is a service account key scoped to the whole organization. She pastes it into the configuration and asks whether anything else has to change in her Claude calls.

One more thing does. When the Anthropic C# SDK is used with a personal or service account key that is scoped to the organization, the request has to carry the workspace ID, and the place for it is the `anthropic-workspace-id` request header. She needs to get the ID of the workspace that the itinerary builder should run in and send it in that header.

The C# SDK has a per-request option for selecting the workspace. It is described under "Select a workspace" on the Developer API keys page of the Claude Platform documentation.